**A QuickBooks deposit that PayPal can't explain**

A bank deposit in QuickBooks with no PayPal counterpart is not necessarily a problem, because it may be a legitimate payout from Square. Flagging it has to wait until every connected payment processor has been examined. To handle this, the matching procedure runs once per processor, separately, and the resulting flags are combined afterward. Anthropic's Small Business plugin sets out this guidance for multi-processor businesses in the settlements reference of its month-end-prep skill.